"Can we ship this" is a question that calls for a complete review of a launch, and so do "review this launch" and "legal review for [feature]". In the Product Legal plugin from the Claude marketplace, such a review measures the launch by two things: the user's framework and the user's risk calibration, which the cold-start interview teaches the plugin. The skill that carries it out is `launch-review`.